**A trailing question makes this reply invalid**

Placing the JSON block below after the tool results looks harmless, yet it is not permitted while Claude's code is waiting for answers:

```json
{ "type": "text", "text": "What should I do next?" }
```

The `user` message must consist purely of blocks such as `{"type": "tool_result", "tool_use_id": "toolu_01", "content": "[{\"customer_id\": \"C1\", \"revenue\": 45000}]"}`. Inside each one, `content` may be a string or `text` blocks, whereas images, documents and other types get rejected. These Claude API requirements come with programmatic tool calling, where tools are invoked from the code execution container (`code_execution_20260120` or later).